Rowan, the financial agent that Rocket Money built on Claude, is meant to stay on a single subject. Aaron Dignan, Rocket Money's VP of Product & AI, gave the reason in Anthropic's case study on the company: "Specialization is what delivers a high quality experience, so Rowan will continue to think about one thing: money." The claim that specialization produces quality is Dignan's.